Jun, a backend developer, pays for Claude Max on his work email. His company has claimed the domain under Claude Enterprise, his personal account is closing, and he fears losing money on time he can't use.

Where he bought the plan decides what happens. A Pro, Max, or Ultra subscription bought directly from Anthropic is canceled automatically, either when he chooses an option ("Bring what you can" or "Start fresh") or when the deadline passes. He receives a prorated refund for any unused time.

For a Google Play subscription, Anthropic asks Google Play to cancel it and refund the unused time. He should then check Google Play and cancel there if the plan is still active. Apple App Store subscriptions are the exception: Anthropic can't cancel or refund them directly.